The IT administrator of a chain of garden centers on Claude Enterprise agrees to issue a credential for a staff adoption report, then tells the developer that she isn't able to create it. She is not the organization's primary owner.

Engagement and adoption data for Claude Enterprise organizations comes from the Claude Enterprise Analytics API, and access to it depends on one role. Only the primary owner of the organization can turn on the Analytics API and create Analytics API keys.

An Analytics API key is an Enterprise Admin API key, created in claude.ai, that has the `read:analytics` scope. The developer's request therefore goes to the primary owner and asks for two things on the API settings page in claude.ai: switch on the **Analytics API** toggle, and create a key with `read:analytics` selected. A Console Admin API key is no substitute, as it cannot call this API.